**What date format do Claude Academy enrollment records use? I figured everyone listed would have a badge date, but my parser crashed on one.**

The timestamps are RFC 3339, such as `2026-12-08T18:04:10Z`, and the badge date can be null. List Academy Enrollments (`GET /v1/organizations/academy/enrollments`, beta, Claude Enterprise organizations only) returns three of them per record:

- `created_at` is when the member first enrolled.
- `badge_issued_at` is when the member's badge for the course was issued. It is null while the member has no badge, so test for null before parsing.
- `updated_at` is the latest of these moments: when Claude Academy recorded the enrollment, the last change to `status` or `badge_issued_at`, and when the member moved the enrollment to this organization.

`created_at` and `updated_at` are always strings.